A performance engineer named Oksana is timing a report generator. She set it up so that a long research document gets reused between calls, then asked for a multi-page summary each time. The stopwatch shows only a modest gain, and she suspects a bug.

Her test hides the effect. Prompt caching in the Claude API, enabled with `"cache_control": {"type": "ephemeral"}` on a content block, only affects input processing time. It does nothing for the time Claude spends generating the response, so a long answer adds time that caching cannot remove. To measure caching speed, she should request a very short output. The Claude Cookbook tutorial (August 14, 2024, `claude-sonnet-4-5`) did this by sending a roughly 187,000-token book and asking "What is the title of this book? Only output the title." The reply took 8 output tokens, which kept generation time low.